**Claude Code OTEL traces: background subagent spans aren't under the call that launched them, and I can't tell which agent ran a tool. Known issue?**

Both points were addressed in Claude Code 2.1.145 (May 19, 2026). For OpenTelemetry (OTEL) tracing, that release put two new attributes on `claude_code.tool` spans: `agent_id` and `parent_agent_id`.

The release also fixed trace parenting. After the fix, the spans of a background subagent nest under the Agent tool span that dispatched it, so the trace hierarchy follows the dispatch. If your traces lack the two attributes or the nesting looks wrong, check the installed version with `claude --version` and see whether it predates 2.1.145.